**No mid-task messages in Cowork on v7.37095.0**

Two conditions decided whether Claude wrote to a person while a Cowork task was still running in Claude Desktop v7.37095.0, the 2026-11-24 release that introduced such messages for third-party (3P) deployments. The model had to be a supported one. The deployment also had to have none of `toolDetails`, `assistantResponses` or `userPrompts` among the values of `otlpContentCapture`. That second restriction belonged to this version and was lifted in a subsequent release.